**`bedrock:InvokeModelWithResponseStream` is needed alongside `bedrock:InvokeModel`**

`bedrock:InvokeModelWithResponseStream` and `bedrock:InvokeModel` are both required for the AWS identity that signs a self-hosted Claude Managed Agents server's calls to Amazon Bedrock. Their scope has to cover two things: the models that you use and the inference profiles that you use. Permissions are only part of the setup, since those models must also be enabled in the AWS account.